**`async_tools.type` as a switch for call handling**

`async_tools` appears on the session response in Claude Managed Agents (beta) and tells code that didn't create the session how to answer its tool calls. Java and PHP name it `asyncTools`; C# and Go name it `AsyncTools`. In Python, a session with the setting on reports:

```python
print(session.id, session.async_tools.type)  # sesn_01... enabled
```

Write the check so that an unfamiliar `type` value, or an extra field in the object, doesn't break it.